Finding a Flourish user from Claude can be done by email, by ID or by name, with `flourish_search_users_by_email`, `flourish_search_users_by_id` and `flourish_search_users_by_name` respectively. Managing invitations takes two other tools: `flourish_invite_user` for inviting a user and `flourish_get_pending_invitations` for retrieving pending invitations. These five tools are part of the Flourish MCP Server, which financial advisors can find in the Claude marketplace on the Flourish Financial listing.